**Source models whose reasoning Claude Sonnet 5.6 keeps**

Claude Sonnet 5.6 inherits reasoning from another model in three cases only: the earlier turns came from Claude Haiku 5.5 or earlier, from Claude Sonnet 5.5 or earlier, or from Claude Opus 5.5 or earlier. That reasoning travels in the thinking blocks of the conversation history. When the blocks come from a different model outside those three groups, such as Claude Opus 5.6, the reasoning doesn't carry over, and the API drops the blocks without billing for them.